**Listed values of `scope` across data export activities**

The `scope` field does not list the same values on every data export activity in Anthropic's Compliance API feed (`GET /v1/compliance/activities`). The field is optional and nullable on all three types, and its string values are:

- `org_data_export_started`: `"member_own_data"`, `"organization"`, `"unspecified"`
- `org_data_export_completed`: `"member_own_data"`, `"unspecified"`
- `org_data_export_accessed`: `"member_own_data"`, `"unspecified"`

Only the started activity includes `"organization"` in its schema.